Claude's Google Slides plugin supports a specific set of tasks on a presentation. Through it, Claude can write a summary of a deck, add slides and rearrange their order, and draft text or change its styling. It can also place tables and images on slides, insert charts from Google Sheets, and pull slides in from a different presentation.